**Q: How can I tell how many tokens the support-desk baseline in single-agent-loop-kit will use, and how far can I trust the number?**

Run the estimate script from `examples/support-desk` in anthropics/single-agent-loop-kit, after the two paid `probe` calls on tasks `t08` and `t09`:

```bash
python3 ../../skill/scripts/estimate.py .claude/hillclimb/support-desk probe --tasks 19 --reps 2 --heavy 3
```

It prints a token range for the full baseline, plus a likely figure. The likely figure assumes that three of the nineteen tasks are as heavy as `t09`, which the runbook says is true of the three that read a device log.

The runbook calls this estimate "rough on purpose". Once the baseline has run, estimates come from the baseline itself and are much closer.